Teams that federate SPIRE workloads with the Claude API but want no public discovery endpoint have to keep the federation issuer's inline keys in step with SPIRE's rotations. The work can be automated in two stages: SPIRE Server exports its JWT signing keys to external storage whenever they rotate, and you then write those keys to the issuer with the Admin API. The export stage is handled by a BundlePublisher plugin set to `format = "jwks"`, with `aws_s3`, `gcp_cloudstorage`, and `k8s_configmap` as the choices.